Each generated care sheet in an aquarium hobbyist app carries a small footer, and the developer wants it to show where the model actually did the work. Right now the footer prints a hard-coded string copied from the request settings.

The Claude Messages API reports this itself. On Claude 4.6 and later models, `inference_geo="us"` asks for inference on US-based infrastructure only, and the response's `usage` object contains an `inference_geo` field, alongside `input_tokens` and `output_tokens`, stating where inference ran. In the Python SDK:

```python
client = anthropic.Anthropic()

response = client.messages.create(
    model="claude-opus-5-6",
    max_tokens=1024,
    inference_geo="us",
    messages=[{"role": "user", "content": "Write a care sheet for neon tetras."}],
)

footer = f"Inference geo: {response.usage.inference_geo}"
```

Reading `response.usage.inference_geo` replaces the constant with the value the API returned, so the footer reflects what happened on that call.